The API, not the application, authors the `Tab Context` footer in the Claude API's browser use tool (`browser_toolset_20260801`). This footer is a text summary of tab state. When a result contains both text and a `browser_state` block, the API builds the footer from the block and appends it after a blank line, which spares Claude a separate `list_tabs` call. Applications must not append such text by hand. The API also deduplicates the footer: tab state identical to what it already rendered is not printed again, so sending the block frequently costs nothing.